Task 5 (Report Assembly) of the initiating-coverage skill, in Anthropic's anthropics/financial-services repository, treats the company research document from Task 1 as material to reuse. Its reference tells Claude not to rewrite those 6-8K words but to carry them over almost verbatim, only reformatting them and adding charts. Writing effort is to go to the quantitative sections of the equity research report instead: projections, scenarios and valuation. Rewriting Task 1 content is the first item in the reference's numbered list of pitfalls.